`CLINotFoundError` is the Python Agent SDK exception meaning that the Claude Code CLI was not found. It is imported from `claude_agent_sdk` and caught with a `try` block around the `async for` loop over `query()`. A suggested fix is to reinstall the SDK package with `pip install --force-reinstall claude-agent-sdk`.

```python
from claude_agent_sdk import query, CLINotFoundError


async def main():
    try:
        async for message in query(prompt="Hello"):
            print(message)
    except CLINotFoundError:
        print(
            "Claude Code CLI not found. Try reinstalling: pip install --force-reinstall claude-agent-sdk"
        )
```